A scale between 0.5 and 3.0 is the range accepted by `zoom` in Anthropic's pdf-viewer plugin. Moving to a page uses `navigate`, looking up a query uses `search`, doing so silently uses `find`, and a matchIndex is what `search_navigate` takes. Entering values into named form fields uses `fill_form`, with a list of name and value pairs written as `fields: [{name, value}, ...]`. The view-pdf skill lists all of these as actions of its `interact` tool.